Data ingestion in the March 2024 Claude Cookbook tutorial on RAG with Claude and MongoDB moves the prepared articles into MongoDB through four operations. The Python notebook connects to the database and collection, clears any existing records from the collection, converts the pandas DataFrame into dictionaries, and loads those dictionaries with a batch operation. The last three operations look like this:

```python
collection.delete_many({})
combined_df_json = combined_df.to_dict(orient="records")
collection.insert_many(combined_df_json)
```